Generated code that ends halfway through a function raises a question: did the reply finish, reach a custom stop sequence, or run into the token ceiling? The Claude API answers it in `stop_reason`, which a Python application can map to an action:

```python
meanings = {
    "end_turn": "finished naturally",
    "stop_sequence": "hit a custom stop sequence",
    "max_tokens": "hit the limit; increase it or use streaming",
}
print(meanings.get(response.stop_reason))
```

Of these three values, the one that points to truncation by the request's limit is `max_tokens`, fixed by a larger limit or by streaming.